**From a model ID to the document that evaluates it**

A string such as `claude-mythos-5-1` raises two questions for someone who finds it in a configuration file. The first is what the string names and how such names work. The second is what Anthropic has published about the safety of the model behind it. The answers are kept in different places.

The string is the model ID of Claude Mythos 5.1 on the Claude API, on Microsoft Foundry, and on both the Google managed and Anthropic managed forms of Claude Models on Google Cloud. Amazon Bedrock adds a prefix, giving `anthropic.claude-mythos-5-1`, or `global.anthropic.claude-mythos-5-1` on bedrock-runtime. For the general rules of naming, the Claude Platform documentation has a page called "Model IDs and versioning", found at https://platform.claude.com/docs/en/about-claude/models/model-ids-and-versions. It treats three subjects together: IDs, aliases and pinned snapshots.

The safety question is answered by the system card, the document that records two things about a model: its safety evaluations and the decisions made about deploying it. Here the mapping from name to document is not one to one. Claude Mythos 5.1, released September 1, 2026, is the same model as Claude Fable 5.1, with the same specifications and pricing, but it is available only to organizations verified through Anthropic's verification programs, such as the Cyber Verification Program. The two names share a single system card, and its address contains both:

https://www.anthropic.com/claude-fable-5-1-mythos-5-1-system-card

A reader who starts from Claude Fable 5.1 and a reader who starts from Claude Mythos 5.1 therefore arrive at the same evaluations and the same deployment decisions.